**Printing a poem as it streams is not the same as building it**

Picture Claude writing a long poem into a `make_file` call with fine-grained tool streaming enabled on the Claude API. An application may print every fragment the instant it lands, and it will also need the finished input at the end. Those are independent tasks, and doing the first does not oblige the code to do the second. The application can respond to fragments immediately while the complete tool input is put together elsewhere, by the SDK's accumulator helper in code that uses one.